**I've been handed a ticket to federate GitHub Actions with our Anthropic account. Which access do I need to request from the admins first?**

Ask for rights on both sides, and look up one ID. On GitHub, Workload Identity Federation (exchanging a GitHub identity token for a short-lived Anthropic access token) needs a repository in which you can edit workflow files and grant the `id-token: write` permission. On the Anthropic side, you need permission in the Claude Console to create three kinds of resource for your organization: service accounts, federation issuers and federation rules.

The ID is your Anthropic organization ID. The Claude Console shows it on the Organization page, at `platform.claude.com/settings/organization`. It also helps to be familiar with those three resource types before you begin.